Agentic Mode is a feature of the 1Password browser extension that protects the user's vault whenever an AI agent is controlling the browser. The moment Claude takes over, the extension locks down automatically and hides its interface. Claude is then limited to the logins and one-time codes that the user approved for the current task, and everything else in the vault stays out of reach.